Attendance handling in the Zoom plugin's example webhook server belongs in two participant events: the `meeting.participant_joined` case carries the comment "Track attendance", and `meeting.participant_left` carries "Update attendance". The start and finish of a meeting have their own cases, `meeting.started` and `meeting.ended`, and the latter cleans up by calling `trackedMeetings.delete(meetingId)` so that the meeting is no longer followed. These four events make up the `switch` statement that processes tracked meetings in Pattern 1 (REST API + Webhooks) of "Retrieve Meeting Details and Subscribe to Events", a guide in the partner-built Zoom plugin of anthropics/knowledge-work-plugins.